A product manager at an online tutoring company lists what a browser classroom needs: small groups, a shared drawing surface, captions, and a way to hide messy bedrooms. She wants to know whether one library covers it all.

According to the Zoom plugin's video-sdk/web skill, the Zoom Video SDK for Web is a JavaScript library with matching features. Subsessions provide breakout rooms, a collaborative whiteboard handles drawing, live transcription gives real-time speech-to-text, and virtual backgrounds offer blur or a custom image.

The library also joins and leaves sessions, starts and stops the camera and microphone, and shares screens or browser tabs. It records sessions to the Zoom cloud, streams live to RTMP endpoints, carries in-session chat, and has a command channel for custom command messaging.